Fetching live exchange rates mid-task, or installing a missing Python library on first use, are steps a script might take on a developer's laptop. Neither is possible for a script bundled in a Skill that runs through the Claude API. The reason is the sandboxed container in which Agent Skills execute there: it blocks network access and disallows runtime package installation, so a Skill aimed at the API cannot rely on either.